**Edits to the example-run records**

The records in `examples/support-desk/example-run/` of Anthropic's `anthropics/single-agent-loop-kit` were edited twice after the 2026-10-08 run. First, the made-up retailer had a different name at the time, and that name was swapped for Tamberwick Home throughout, including inside the results, traces and diff. Second, the measured results and the findings drawn from them were removed from the run's write-up and from `plan/PLAN.md`. According to the write-up, nothing else in the records was changed and nothing was rerun.